**Q: What headline results did EvenUp report with Claude?**

Anthropic's case study on EvenUp, a personal injury (PI) legal AI startup, listed several. Drafting that had taken 8 to 15 hours of skilled work per case came back in minutes. Settlement offers rose 300% for firms presenting the full damages picture with cited evidence. Case discovery response time dropped from 5 hours to 30 minutes, and drafts were delivered with 16% greater completeness and fewer missing records. A lead case manager at a national PI firm using EvenUp also said the firm was "seeing demand output that is 3x over what we've produced internally."